**How to steer synthetic test generation by editing Claude's plan**

In the Claude Cookbook's Python notebook for synthetic test data, Claude writes a plan before it invents values for a prompt template's `{{variables}}`. You can revise that plan and hand it back. The notebook runs on `claude-sonnet-5-5` through the Claude API.

1. Generate a first case with `get_test_data(prompt_template, examples, custom_planning=None)`. The helper builds its request with `format_prompt_template_for_synth_evals`, sends it as one user message through `CLIENT.messages.create(max_tokens=8000, messages=messages, model=MODEL_NAME)`, and returns Claude's text.

2. Read the part in `<planning>` tags. The request asks for two things there: a summary of the template with the goal of the user who made it, and a description of what a paradigmatic, realistic value of each variable looks like.

3. Extract the plan, keep the tags around it, and edit the wording.

```python
result = get_test_data(prompt_template, [])
planning_match = re.search(r"<planning>(.*?)</planning>", result, re.DOTALL)
planning_text = "<planning>\n" + planning_match.group(1).strip() + "\n</planning>"
```

4. Call `get_test_data(prompt_template, [], planning_text)` with the edited string. Inside the helper, this code extends the prompt:

```python
if custom_planning:
    synth_eval_prompt_ready += (
        "\n\nUse exactly this plan instead of writing your own <planning>:\n"
        + custom_planning
        + "\n\nThen output the <variables> block."
    )
```

The plan travels in the user turn, so the request remains a single message. Nothing in this code adds tags, which is why step 3 restores them: `custom_planning` is expected to include `<planning></planning>` already. The closing sentence directs Claude to the `<variables>` block, the part of the reply that holds the generated values.